A real-estate site has two jobs that compelled Claude Fable 5 to use a particular function. One looks up property records. The other used a dummy function purely to get listing data back as well-formed JSON. Claude Fable 5.2 returns a 400 error for forced `tool_choice`, so each job needs a new approach.

For the lookup, where a real call is wanted, keep `tool_choice` at `auto`, mention the tool by name in the instruction, and add `strict: true` to the tool definition. That setting is strict tool use, which makes the call match the tool's schema.

The dummy function can go. When forcing served only to obtain schema-valid JSON, JSON outputs is the feature to use.

Both features are structured outputs, which Claude Fable 5.2 doesn't offer in organizations with customer-managed encryption keys. There, omit `strict` and validate in code.